**Q: `~/.aws` or `~/.aws/` in `denyRead`? A teammate insists that directories need the slash at the end or Claude Code won't match them.**

Either form works. In the `sandbox.filesystem` lists, which set the paths that sandboxed commands can read and write, Claude Code strips a trailing slash from a directory path. `~/.aws` and `~/.aws/` therefore match the same directory, and listing both adds nothing. The rule holds for the other lists in that object too, such as `allowWrite` and `denyWrite`.

```json
{
  "sandbox": {
    "filesystem": {
      "denyRead": ["~/.aws"]
    }
  }
}
```

Here the `~/` prefix makes the path relative to your home directory.